A freelance developer ships one Claude Code mod, a plugin that draws its own interface, to clients who don't all work in a terminal. One client uses the Desktop app and another uses the VS Code extension. He wonders whether each will see which key presses his "Run report" button.

In the Desktop app, a `Button` with a `hotkey` shows that hotkey as a small key beside the label, or beside the children if the button has any. This holds for both styles, the default bracketed button and one with `plain: true`, so the Desktop client sees the key either way.

The VS Code extension shows the label, and the hotkey does nothing there in either style. That client clicks the button or presses Enter on it, so the developer's instructions for VS Code users shouldn't tell them to press the key.